A colleague told Dmitri, a purchasing officer, that Claude could handle multi-step jobs across his files and tools. He has an account but can't tell where to begin, and his home page doesn't look like his colleague's.

What he is looking for is Claude Cowork, which takes on whole tasks and delivers finished work. To begin, Dmitri opens either the Claude desktop app or claude.ai and signs in. Then he checks the home page. If it shows a Cowork tab, he selects that tab. If no such tab appears, he simply starts a new conversation instead. The one choice to make up front is the app: when the task involves files stored on his computer, he should use the desktop app.